A lab administrator rebuilds a Claude apps gateway test environment on AWS a day after tearing down an older copy, and `terraform apply` fails with a name conflict.

The Terraform module in `examples/gateway/aws/terraform` of anthropics/claude-code gives its three Secrets Manager secrets fixed names. A secret deleted with the default 30-day recovery window keeps its name reserved, so a later apply fails until the window elapses. With `deletion_protection = false`, the destroy deletes the secrets immediately (`recovery_window_in_days = 0`). After destroying a deployment that still had `deletion_protection = true`, or an older copy of the module, the scheduled deletions must be cleared before re-applying:

```bash
for s in gateway-postgres-url gateway-jwt-secret gateway-oidc-client-secret; do
  aws secretsmanager delete-secret --secret-id "$s" --force-delete-without-recovery
done
```